After moving a home-renovation planner from one Claude model to another, its developer wonders whether the reasoning behind Monday's kitchen budget still reaches Claude on Friday. She considers writing a routine that trims and condenses old reasoning so that the two models behave alike.

On the Claude API, that reasoning comes back as thinking blocks in the assistant turns. Which earlier thinking blocks are kept in a conversation depends on the Claude model, so what she observed on one model doesn't establish the rule for the other, and she should check it for each model she uses.

The trimming routine is risky. A thinking block that is edited, reordered, or dropped from a run of blocks causes a 400 `invalid_request_error`, and this applies to any assistant turn, including old ones. The planner should send every assistant turn back exactly as received, `redacted_thinking` blocks too.